**How Claude API beta features are named**

A beta feature of the Claude API is an experimental capability that a request opts into by sending the feature's name in the `anthropic-beta` HTTP header. These names typically take the form `feature-name-YYYY-MM-DD`: a hyphenated description followed by a four-digit year, a two-digit month and a two-digit day. The context editing beta is an example, and its name is `context-management-2025-06-27`.

The trailing date records when the beta was released. In `context-management-2025-06-27`, the suffix says the beta was released on June 27, 2025. Other names read the same way: `managed-agents-2026-04-01`, used for the `/v1/agents`, `/v1/sessions` and `/v1/environments` endpoints, carries a release date of April 1, 2026, and `mcp-tunnels-2026-06-22`, used for `/v1/tunnels`, carries June 22, 2026.

The pattern is useful for reading a name, but it is not a recipe for building one. It describes what is typical, not what is guaranteed, and the descriptive part can differ from the everyday name of the feature: context editing is enabled by a string that begins with `context-management`. Each feature's documentation states the exact beta name, and that string is what belongs in the header, unchanged.

```http
POST /v1/messages
Authorization: Bearer YOUR_API_KEY
anthropic-version: 2026-10-21
anthropic-beta: context-management-2025-06-27
content-type: application/json
```

Beta features may have breaking changes with notice, and they may be deprecated or removed. Updates to them appear in the release notes.